# Pull request: trim replayed thinking blocks from the ends only

**Context.** The agent calls Claude Mythos 5.1 on the Claude API and replays earlier assistant turns with their `thinking` blocks. Preserved thinking applies to this model, so the API checks replayed blocks against the conversation that produced them.

**Old behavior.** The history trimmer deleted the longest thinking blocks wherever they sat. Label five blocks A to E: the trimmer might send A, B, D, E. The API rejects D, the block that follows the gap. A reorder such as A, C, B is rejected as well.

**New behavior.** The blocks we keep always form a contiguous window of the original sequence.

| Kept blocks | What was dropped | Result |
|---|---|---|
| C, D, E | front | accepted |
| A, B, C | back | accepted |
| B, C, D | both ends | accepted |
| A, B, D, E | middle | D fails |

**How the bug was found.** The prefix comparison in `prefix_diff.py`, the script that diffs consecutive captured requests, ignores the thinking blocks themselves, just as it ignores key order and the smaller cases listed in the script's header (a tool field left at its default, one turn split into several messages). Changes to the blocks surface on a separate line marked `!` and printed as `CHAIN-BREAK`. That line fires when already-sent turns return with their thinking blocks changed in a way the API rejects. We had been reading it as advisory. It is a break, and the script counts it in its exit status.

**Reviewer, please also check.** `CHAIN-BREAK` has a second trigger: summarized messages that remain in the request when they should have been removed. If the line still appears on new captures, inspect the summary path before suspecting the trimmer.